**If I put a repo's https address in Claude Code's `blockedMarketplaces` as a `url` entry, can someone get around it by tacking on `.git` or `#some-branch`?**

No, not on Claude Code v2.1.232 or later. In those versions, `url` entries in the managed `blockedMarketplaces` blocklist also apply when a user adds an `https://` repository URL that Claude Code clones rather than fetches. A bare `github.com` or `gitlab.com` repository URL is the typical case. When an entry names that URL, the user can't add it as a plugin marketplace.

The comparison disregards the `.git` suffix and any ref the user appends after `#`, so neither variation slips past the entry.